During a demo of a remote music-lesson app, the teacher and the student both get into the session, yet the student's camera feed never shows up on the teacher's screen. The developer had expected other people's video to appear by itself once they joined.

The Zoom plugin's Video SDK runbook, kept in Anthropic's `knowledge-work-plugins` repository, addresses that expectation directly: "Do not assume remote video auto-renders." With the Zoom Video SDK, the runbook calls for an event-driven attach/detach flow for participant video, meaning the app attaches and detaches each participant's video in response to events.

Two kinds of events need handling, according to the runbook: users joining and leaving, and peer video state changes. The developer's app needs handlers for both. The runbook's decision tree also lists a missing remote attach flow as the cause when only local video works.